**Troubleshooting streamed messages in the Claude Java SDK**

These entries cover Java code that streams from the Claude API and uses `MessageAccumulator`, the SDK helper that turns streaming events into a final `Message`.

*Symptom: `accumulator.message()` throws.*

The method works only when the stream has been read to its end. Look for code that stops consuming events early or that asks for the message while events are still pending. Move the call below the point where the stream finishes:

```java
MessageAccumulator accumulator = MessageAccumulator.create();
try (StreamResponse<RawMessageStreamEvent> streamResponse = client.messages().createStreaming(params)) {
    streamResponse.stream().forEach(accumulator::accumulate);
}
Message message = accumulator.message();
```

*Symptom: a tool call in the accumulated message has `{}` as its input.*

An empty object is what the accumulated message holds when the tool input was cut off or was not valid JSON. The value looks the same in both cases, so inspect `stopReason()` as well as the input itself, and do this before executing the tool.

*Symptom: with the streaming tool runner, a tool executed on bad input.*

The tool runner is the SDK component that runs tools for you, and `toolRunner.streaming()` is its streaming mode. It will run a call whose input is invalid JSON. The runner is the one that executes the call, so the validation belongs inside the tool.

*Symptom: with the streaming tool runner, a tool call never ran.*

Check whether the `max_tokens` limit truncated that call. `toolRunner.streaming()` skips a tool call that `max_tokens` cut off, so the missing execution is expected behavior in that case.